research-report is one of the two components included in Research Report Writer, a plugin in the Claude marketplace. Its description says that it answers a research question using figures and quotes drawn from the text of the sources. The same description says to use it whenever someone asks for a report, a briefing, a literature review, a comparison or a fact check.